Lesson plans at an online language school are written by an agent, which is then asked in the same conversation whether it covered everything. The developer would prefer a reviewer that stands apart from the drafting, and feedback more precise than a single pass or fail.

An outcome in Claude Managed Agents (beta) comes with such a reviewer. Sending a `user.define_outcome` event with a task `description` and a `rubric` brings in a grader that is separate from the agent and works in its own independent context window.

The grader scores each iteration of the lesson plan against the rubric. What goes back to the agent is the set of gaps, criterion by criterion. If the rubric lists a vocabulary table, a dialogue and an answer key, and only the answer key is absent, that criterion is the gap the agent receives for its revision.